**I want an audit log of why Claude filled in a tool's arguments. If I force the tool under adaptive thinking, will the reasoning appear first?**

No reasoning will be there to log. On the Claude API, where a model accepts forced tool use with adaptive thinking (`thinking: {"type": "adaptive"}`), the forced call skips thinking. The response content starts with the tool call and includes no `thinking` block. Some listed models don't accept forced tool use with adaptive thinking at all.

Write your parser so that a missing block is normal, selecting by `type` rather than by position. In Python, for a Messages API `response`:

```python
summaries = [b.thinking for b in response.content if b.type == "thinking"]
```

After a forced call, that list is empty.